An organization with user profiles on the Claude API does not always run eligibility checks on the customers who use Claude through its product or platform. It skips them when Anthropic has said that those end customers apply directly to Anthropic. What they are applying for in this arrangement is zero data retention (ZDR), and the condition is that Anthropic told the organization this path applies.